**SDK retry skips some refused streams on Claude Haiku 5.5**

*My understanding was that the SDK's fallback picks up every refusal. With Claude Haiku 5.5, though, some streams still finish refused and no second model takes over. Did I misconfigure it?*

Not necessarily, because partial coverage is expected with this model. Client-side fallback is the mechanism in which the SDK retries a refused request on a different model. On Claude Haiku 5.5, it retries only some of the refusals that happen during a stream. The Client-side fallback reference lists which ones for each SDK, so look up the SDK that you use.

Moving the retry into the API isn't an alternative, since Claude Haiku 5.5 has no server-side fallback. Keep your own handling for streams that end with `stop_reason` `"refusal"`: discard the partial text and show the user a message.